**I have a `work` object from the poller. How do I execute it?**

*Python SDK, self-hosted sandbox for Claude Managed Agents, webhook-triggered. Full call signature, please.*

Build a worker with a working directory and await its `handle_item()` method:

```python
await client.beta.environments.work.worker(workdir="/workspace").handle_item(
    work_id=work.id,
    environment_id=environment_id,
    session_id=work.data.id,
    environment_key=environment_key,
    work_secret=work.secret,
)
```

Three arguments come from the claimed item: `work.id` for `work_id`, `work.data.id` for `session_id`, and `work.secret` for `work_secret`, which lets the worker mount the session's memory stores. The other two, `environment_id` and `environment_key`, come from `ANTHROPIC_ENVIRONMENT_ID` and `ANTHROPIC_ENVIRONMENT_KEY`. The call downloads skills, runs tool calls, posts results, and returns. `/workspace` must already exist and be writable by the handler's user. The feature is in beta.